If a token in a Claude Code HTTP hook's request header arrives as an empty string, check whether the variable was permitted. Claude Code substitutes empty strings for references to environment variables that the hook hasn't listed. The list is `allowedEnvVars`, and no interpolation works without it. Once a name is on that list, either `$VAR_NAME` or `${VAR_NAME}` resolves inside the values of `headers`, the field of key-value pairs that adds HTTP headers to the hook's POST request.

```json
"headers": { "Authorization": "Bearer ${MY_TOKEN}" },
"allowedEnvVars": ["MY_TOKEN"]
```